**Reconciling a month of Claude Mythos 5.1 usage, line by line**

An analyst at a verified organization receives these token totals for `claude-mythos-5-1` and checks each against its rate. MTok means one million tokens.

| Line | Tokens | Rate per MTok | Cost |
| :-- | :-- | :-- | :-- |
| Input | 30M | $10 | $300 |
| Output | 6M | $50 | $300 |
| 5-minute cache writes | 8M | $12.50 | $100 |
| 1-hour cache writes | 2M | $20 | $40 |
| Cache reads | 200M | $0.25 | $50 |
| Batch API input | 40M | $5 | $200 |
| Batch API output | 4M | $25 | $100 |

The seven lines total $1,090.

The last two rows use half of the base rates, because the Batch API discounts input and output alike by 50%. At full price, the same 40M and 4M tokens would have cost $600 rather than $300.

The cache read row is where a generic formula fails. A read on Claude Mythos 5.1 costs 2.5% of the base input price, a rate it shares with Claude Fable 5.1, Claude Fable 5.2 and Claude Mythos 5.2. Claude Opus 5.6, Opus 5.5, Sonnet 5.6 and Sonnet 5.5 use 5%, and the general rate is 10%. Applying 10% here would overstate the line fourfold, at $200.

The analyst then reprices the first two rows for Claude Fable 5.2, which charges $8 for input and $40 for output: $240 plus $240, or $480 against $600. On the listed specifications the two models match, with a 1M-token context, 128K maximum output, always-on adaptive thinking, `high` default effort and a June 2026 reliable knowledge cutoff.